**The bash tool puts three session decisions on the developer**

The bash tool (`bash_20250124`), through which Claude requests shell commands, leaves three decisions to the application that calls the Claude API: when the shell session begins, how long it stays alive, and when it gets restarted. The reason is that the API is stateless, so nothing about the shell is carried from one request to the next. To give Claude continuity, the application holds a single bash process open across tool calls and runs each requested command inside it.